**Q: How would someone reviewing an estate brief trace a value back to where it came from?**

The estate-and-tax-brief skill in Anthropic's Claude for Financial Advisors plugin has Claude preserve citations so an advisor or reviewer can check a value against its system. A citation stays beside its value, or in a numbered note under the table that the value points to. It names the system, keeps its citation id and page, and has nothing shortened except the document's name. Links returned under `sources:` go whole beside the system's name in set places: the Actual titling / beneficiary cell for systems reporting account titling, the first line of the part another read fills, or, for a read with no value, its "Nothing found" sentence or pending marker. They never form a separate list of links.